Three header values come up when Claude's Messages API talks to remote Model Context Protocol (MCP) servers. One of them, `mcp-client-2025-04-04`, marks the previous version of the feature and is now deprecated. Another, `mcp-client-2025-11-20`, appears in Anthropic's basic Python example as `betas=["mcp-client-2025-11-20"]`. The third, `mcp-client-2026-11-21`, is the header listed for the feature itself. All three belong to the MCP connector, which remains in beta.